**Should every conversation fetch its own token?**

A museum runs a collection research agent on a self-hosted Claude Managed Agents server. Its model gateway takes short-lived tokens that identify only the museum, yet each new session fetches a separate one. The developer wonders whether sessions can share.

With the `oauth_exchange` credential supplier, the assertion callback that you build decides this in its reply. It answers with status `200` and a body holding the signed statement and a `reuse` value:

```json
{ "assertion": "<signed JWT>", "reuse": "session" }
```

`session` is the default. It limits the token to the session in the request, which suits a token that names one user. Returning `deployment` lets sessions share the token. The museum's token names the organization and no person, which is the only case where `deployment` should be returned. If the museum later issues tokens that name individual curators, the callback should answer `session` for them.